**Q: Claude's chiming in too much. Just shut it off?**

Not as the first move. When Claude Tag's untagged replies (the ones it posts without an @-mention) make a channel noisy, start by giving Claude more specific guidance about what to respond to. For instance:

```
@Claude answer questions about our decisions and the work we're doing. Skip scheduling.
```

A message like this refines Claude's behavior through the channel's notes, telling it which topics to pick up and which to pass over, and Claude confirms the change. Turning untagged replies off for the channel remains an option if tighter guidance doesn't solve the noise.